**Fellowship selection at Brian Impact Foundation, before and after Claude**

Brian Impact Foundation, a nonprofit that supports individual innovators through fellowships, changed how it finds and evaluates candidates after adopting Claude. It uses Claude through a platform of its own called BEES (Benevolence Enhancing Expert System). The comparison below follows Anthropic's customer case study.

| Aspect | Before | With Claude |
|---|---|---|
| Finding candidates | Recommendations from members of the foundation's expert network | BEES helps identify prospective candidates |
| Candidates reviewed in a year | 200 | Over 20,000 |
| Gathering background | Laborious manual searches on each prospective fellow | Information surfaced in a custom web app |
| Reviews per candidate | Earlier level | Three times as many |

The older approach had a weakness the team recognized. Depending on expert recommendations meant it was potentially missing innovators who could benefit from the foundation's support, but it had neither the time nor the resources to broaden the search.

Breadth and depth both grew. The rise from 200 to over 20,000 candidates is a hundredfold increase over the previous year. Claude also accelerated the review of applications, and project director Soomin Syd Kim reported, "We tripled the number of reviews for each candidate."

For reviewers, the daily difference was the custom web app, which was designed to make it easy to review everything about a prospective candidate or applicant. Kim called the move away from manual searching "really huge in terms of improving efficiency in resource allocation."